**Will the SDK clean up nonstandard keywords for me?**

*I use Zod's `.meta()` a lot in TypeScript. Can I trust the Claude SDK to deal with whatever it adds?*

Only on one path. The TypeScript and Python SDK helpers for JSON outputs take keywords that aren't part of JSON Schema and move them into `description`. Two other paths get no such treatment: strict tools (`strict: true`) and raw schemas keep those keywords as they are. Because most nonstandard keywords return a 400 error in Claude structured outputs, you have to remove them yourself in those two cases. If one Zod definition feeds both a JSON output and a strict tool, the tool's copy needs the cleanup. Some rules differ on Claude 5.5 and earlier models.